**Bad credential or missing permission: which class fires?**

A malformed, revoked or expired API key gets a 401 from the Claude API, while a key that isn't allowed to use a resource gets a 403. Ruby code rescues `AuthenticationError` for the first and `PermissionDeniedError` for the second. PHP code catches `AuthenticationException` and `PermissionDeniedException`. Java shares PHP's 403 name but calls the 401 class `UnauthorizedException`.

```ruby
begin
  # Claude API call
rescue Anthropic::Errors::AuthenticationError => e
  # 401
rescue Anthropic::Errors::PermissionDeniedError => e
  # 403
end
```